**Choosing the principal that an agent's runs execute as**

Runs of a Claude Managed Agents agent execute under an execution principal, and the Anthropic Terraform provider lets you configure it per agent. If you leave the setting out, the default is stored. The default is also stored when null is sent and when the value sent is `{"type": "service_account"}`. On the `anthropic_beta_agent` resource, this optional setting is called `execution_identity`.